Anthropic's page for its webinar "Secure the Advantage: A CISO's Guide to Agentic AI" opens by describing the position that chief information security officers (CISOs) are in. According to Anthropic, they are being asked to approve agentic AI use cases that didn't exist six months earlier. The page adds that they often face these requests without three things: a governance playbook, a risk model, or a peer benchmark to work from.